On call at a media company, Aisha sees that one Claude Code host has stopped checking in successfully, and she wants the reason without searching through logs.

The self-hosted runner, the process that executes Claude Code cloud sessions on a company's own hosts, puts that reason in its health response. She can call `GET /healthz` on the runner's health port and read `last_error`, which tells why the last poll failed. The field requires Claude Code v2.1.347 or later, and self-hosted environments are in public beta on Team and Enterprise plans.

Aisha should know who else can see this text. Anyone able to reach the health port can read `last_error`, and it can contain host names along with wording that came from a proxy or from the server.